ZDR, short for Zero Data Retention, is not switched on by default for Claude Platform on AWS. Its policy is the same as on the first-party Claude API, and an organization obtains it by asking its Anthropic account representative. For production workloads coming from Amazon Bedrock that depend on data-retention guarantees, two things need confirming before migration: that ZDR is enabled for the organization, and that it applies to the particular models in use.